A personal-finance coach built on the Claude API starts with read-only budgeting tools. Once the user links a savings goal, the app wants Claude to gain a transfer-scheduling tool in the same conversation. The obvious code appends a definition to the request's `tools` array.

On a Claude model that runs the prefix check, that edit is risky: a request that changes `tools` can come back with a 400 error, even right after a compaction. Editing `tools` also invalidates the prompt cache from the very start, because tools come first in the matched prefix.

The feature that fits is "add, remove, or turn off tools", which introduces the new tool in a message while the top-level `tools` stays as originally sent. It is in beta, and sending such changes in `messages` depends on the platform supporting it.